Ravi maintains a packaged workflow that helps Claude draft release notes for his software team. He wants to know how thoroughly to check it, and where. Anthropic's Complete Guide to Building Skills for Claude describes three levels of rigor for testing a skill, which is a workflow defined in a SKILL.md file.

The lightest is manual testing in Claude.ai: Ravi runs queries directly and observes the behavior. It needs no setup and allows fast iteration. The next is scripted testing in Claude Code, where test cases are automated so that validation can be repeated each time the skill changes. The most rigorous is programmatic testing via the skills API, where he builds evaluation suites that run systematically against defined test sets. Ravi starts by typing requests into Claude.ai, and scripts his cases in Claude Code once he begins editing the skill weekly.